An application that stores Claude Managed Agents (beta) session IDs should keep them whole, prefix included, if it plans to list session files later. An ID looks like `sesn_011CZx...`, and the API checks its prefix when the ID is used to filter a Files API list. The string returned by `sessions.create()` therefore goes verbatim into the filter parameter, `scope_id`, alongside the `managed-agents-2026-04-01` beta header that the filter requires.